A developer on a hotel chain's infrastructure team is making a first call to fetch the signed summary of Anthropic's access records and is unsure how to authenticate.

Requests to the Access Transparency transparency log (beta) look like any other Compliance API request. The Compliance Access Key goes in the `x-api-key` header, alongside an `anthropic-version` header. This call fetches the latest checkpoint, the signed statement that commits to every log entry:

```bash
curl --fail-with-body -sS \
  "https://api.anthropic.com/v1/compliance/transparency_log/checkpoint" \
  -H "x-api-key: $ANTHROPIC_COMPLIANCE_ACCESS_KEY" \
  -H "anthropic-version: 2026-10-21"
```

Correct headers are not sufficient on their own. The Compliance API must also be enabled for the organization, and if it is not, the endpoint responds with `400`. The same two headers apply to all six transparency log endpoints.